A process-improvement analyst at a Claude Enterprise organization wants to learn which browser chores colleagues hand to Claude, such as filling supplier forms, so that common ones can become proper integrations. So far she has relied on colleagues pasting screenshots.

The Compliance API can supply the transcripts. On September 18, 2026, its local session endpoints began also returning transcripts of Claude in Chrome sessions. The capability was released in beta for Claude Enterprise organizations.

A developer helping her needs three details:

- Claude in Chrome sessions carry the `product_surface` value `claude_in_chrome`.
- The organization's existing Compliance Access Key works.
- The required scope is `read:compliance_user_data`.

The `product_surface` value is what distinguishes these browser sessions from the other sessions that the same endpoints return.